In an invoice processing tool, workers sometimes wait for a clerk to answer a pending request. One clerk returns from lunch to find the worker marked `terminated`, though nobody closed it and the request is still on screen.

The worker was a thread (one agent's event stream) of a workflow run in Claude Managed Agents dynamic workflows (beta, header `managed-agents-2026-04-01`). The server archives each run thread no later than the end of its run. Archiving can come earlier, as soon as the thread returns its result or the run finishes with it. An archived thread has status `terminated`.

If the thread is still running or waiting on the client at that moment, the server stops it first, and any call from it that still waits on the client is void. The tool should clear a thread's pending requests when `session.thread_status_terminated` arrives for it.